`Requests sent from a sandbox with restricted network access are not allowed to create, change or delete memory stores or memories.` is the start of a 403 from the Claude API. Code in a `limited` cloud sandbox of Claude Managed Agents (beta, header `managed-agents-2026-04-01`) receives it for a memory store, memory, or memory version request that makes a change. Requests that fail because another organization owns the key are not covered by it; they have their own message. The fix is to move the call out of the sandbox.